**Design question. I'm building a support bot on the Claude API that should run for years, probably longer than I'll be at this company. Personal key or service account key? Does it even matter?**

It matters on the day you leave. A personal key stops working when its user is removed from the organization, so a bot that authenticates with yours goes down with your offboarding.

A service account key acts as a service account, which is a non-human identity. It continues to work even after the person who created it is removed, so you can create it yourself and the bot outlasts your membership. The condition is that the service account stays unarchived: archiving it makes its keys stop working.